**`get_prompt` in a Python MCP client**

`get_prompt` is an async method of a Python Model Context Protocol (MCP) client that retrieves one prompt from the MCP server. It accepts `prompt_name`, which identifies the prompt, and `args`, a `dict[str, str]` holding values for the prompt's variables. The method passes both to the session's `get_prompt()` function, awaits the result, and returns its `messages` attribute.

```python
async def get_prompt(self, prompt_name, args: dict[str, str]):
    result = await self.session().get_prompt(prompt_name, args)
    return result.messages
```